**Q: I always open a blank chat for each handout so the AI doesn't get muddled by earlier stuff. Is that the recommended way?**

Claude Academy's AI Fluency for Educators course points the other way. Its fourth lesson holds that established context makes each new workflow better than starting fresh.

This falls under Description, one of the 4Ds (Delegation, Description, Discernment, Diligence). For material creation, Description means drawing on the course context you have already built with the AI and then adding the specific requirements of each material. For a slide deck, those additions include your presentation style and visual preferences. For a quiz, they include the level of understanding you are assessing. Context built earlier makes material creation more coherent and effective.